A customer of a form-building tool writes in angrily because notifications aren't arriving. Yusuf, the agent on shift, finds that a setting was entered wrongly and that a help article already explains it. He wonders whether the complaint should still go up the chain.

According to the customer-escalation skill in Anthropic's customer-support plugin, it should be handled in support. The skill lists five such cases: the issue has a documented solution or known workaround, it is a configuration or setup issue that support can resolve, the customer needs guidance or training rather than a fix, it is a known limitation with a documented alternative, or previous similar tickets were resolved at the support level. Yusuf's ticket matches the first two. Claude is told to check these criteria in the skill's first step, to confirm that an issue warrants escalation.